**Bringing terminal conversations into the desktop app**

For weeks, a backend developer named Sofia worked with Claude Code in her terminal. She now prefers Code in Claude Desktop, but her earlier conversations about a database migration aren't in its list, and she has been copying parts of them over by hand.

Claude Desktop v1.20186.0 (2026-07-09) added a Troubleshooting option in Code for this case. It imports Claude Code CLI sessions, the ones run from the command-line interface, into the session list. The import covers sessions found on this computer, meaning the one where Claude Desktop is running. Sofia runs the Troubleshooting import option on the laptop where she did the terminal work, and the CLI sessions it finds there are added to the Code session list.